**Governing many users without per-person setup**

In a larger organization, setting surface access and consumption budgets individual by individual does not scale well. An admin can instead collect users into groups, either built by hand or synced from an identity provider, and decide access and budgets for each whole group. On Claude Enterprise this capability is called role-based access controls, or RBAC, and it is the most scalable approach to governing Claude usage at that size.